**Q: I called the create endpoint for a dream and got back `"status": "pending"` with nothing in `outputs`. Did it break?**

Nothing broke. That is the normal response from `POST /v1/dreams` in the Claude API (beta, header `anthropic-beta: dreaming-2026-04-21`). A dream is an asynchronous job that reorganizes a memory store from past sessions, so the create call returns before the work starts, with `status` at `pending` and `outputs` as an empty array. Your code then polls the dream until `status` becomes `completed`, `failed`, or `canceled`. Along the way you may see `running`. The three ending statuses are final: after a dream reaches one of them its status never changes again, so you can stop polling at that point.